Ravi's insurance-tech team reaches Claude through Claude Platform on AWS and holds AWS credentials. He needs a lasting place for an agent's notes, and the sample he found uses a bearer API key.

On Claude Platform on AWS, he creates a memory store (a beta, named container for agent memories) by posting to the regional `aws-external-anthropic` host and signing the request with SigV4:

```bash
curl https://aws-external-anthropic.$AWS_REGION.api.aws/v1/memory_stores \
    -H 'Content-Type: application/json' \
    -H 'anthropic-version: 2026-10-21' \
    -H 'anthropic-beta: agent-memory-2026-07-22' \
    --aws-sigv4 "aws:amz:$AWS_REGION:aws-external-anthropic" \
    --user "$AWS_ACCESS_KEY_ID:$AWS_SECRET_ACCESS_KEY" \
    -H "x-amz-security-token: $AWS_SESSION_TOKEN" \
    -H "anthropic-workspace-id: $ANTHROPIC_AWS_WORKSPACE_ID" \
    -d '{
          "name": "x"
        }'
```

The `--aws-sigv4` and `--user` options handle signing with his access key pair. His session token goes in `x-amz-security-token`, and `anthropic-workspace-id` names the workspace. The beta header applies here too, with `managed-agents-2026-04-01` as the alternative value.